**Brand Radar tools in the Ahrefs plugin**

Brand Radar is a group of nine tools in the Ahrefs plugin for Claude, all sharing the `brand-radar-` prefix. Three stand alone, and the other six form history and overview pairs for impressions, mentions and share of voice (`sov`):

```
brand-radar-ai-responses
brand-radar-cited-domains
brand-radar-cited-pages
brand-radar-impressions-history
brand-radar-impressions-overview
brand-radar-mentions-history
brand-radar-mentions-overview
brand-radar-sov-history
brand-radar-sov-overview
```

These names appear in the tool list on the plugin's Claude marketplace page.